Branded t-shirts, polos, sweatshirts and jackets for a team are one of three business needs that VistaPrint says it can help meet, according to its plugin page in the Claude marketplace. Alongside that custom apparel, VistaPrint names signage and displays for a business getting ready for an event, and gifts and giveaways meant for a company's employees and customers.